Who starts an agent and where its output goes tells you which kind it is in the Python Claude Agent SDK. If your code starts it with `client.query()` and its output streams back to you, it is the main agent, configured through `ClaudeAgentOptions`. If another agent starts it by calling `Task(...)` and receives one message in return, it is a sub-agent. You still write the sub-agent's definition yourself, with `AgentDefinition`, but the invocation belongs to the main agent rather than to your code.